**Q: How many extra models do I gain for advisor work by calling the Claude API directly instead of going through Claude Platform on AWS?**

Four, and all of them are Mythos models: Claude Mythos 5.2, Claude Mythos 5.1, Claude Mythos 5 and Claude Mythos Preview. They bring the Claude API's list to 19 for the advisor, which lets an executor model get strategic guidance from a second model mid-generation.

The other 15 match the AWS list: Claude Fable 5.2, 5.1 and 5; Claude Opus 5.6, 5.5, 5, 4.8, 4.7 and 4.6; Claude Sonnet 5.6, 5.5, 5 and 4.6; and Claude Haiku 5.5 and 4.5. On the Claude API, the Messages API and Claude Managed Agents share these same 19 models, and both carry beta status.